`defer_loading` keeps a tool's definition out of the system-prompt prefix in a Claude API request. When the model later finds the deferred tool through tool search, the feature for loading tools on demand, the definition is appended inline to the conversation history as a `tool_reference` block. Nothing in the prefix changes when this happens, so prompt caching is preserved.